**Detecting the end of a turn without a stream**

To learn when a Claude Managed Agents session has finished its turn without opening a stream, inspect the last event at intervals. Idle status alone is not enough, since a session also goes idle when a custom tool call needs a response. Check that `stop_reason.type` equals `end_turn`, and exit on termination too. In the Python SDK, this is the `client.beta.sessions.events.list` polling pattern, and the agent's reply is then read from the `agent.message` events.

```python
import time

client.beta.sessions.events.send(
    session_id=session.id,
    events=[{
        "type": "user.message",
        "content": [{"type": "text", "text": "Make the tests pass."}],
    }],
)
while True:
    time.sleep(2)
    events = client.beta.sessions.events.list(session.id).data
    last = events[-1] if events else None
    if last and last.type == "session.status_terminated":
        break
    if (
        last
        and last.type == "session.status_idle"
        and last.stop_reason
        and last.stop_reason.type == "end_turn"
    ):
        break
```